**`proxy`, `stream_idle_timeout` and `webhook_key` on cloud clients**

`proxy`, `stream_idle_timeout` and `webhook_key` are client options in the Anthropic Ruby SDK. Version 2.23.0, released on 2026-12-18, made the SDK's cloud clients accept all three. The change was listed as a client feature of that release, and it applies specifically to the cloud clients.